# Design note: a Java service built on Claude structured outputs

**Goal.** The service returns lists of books as Java objects through structured outputs, which keep Claude's response within a JSON schema. It uses the Claude Java SDK.

**Model.** The service calls `claude-opus-5-6`. The other supported models are `claude-opus-5-5`, `claude-opus-5`, `claude-opus-4-8`, `claude-opus-4-7`, `claude-opus-4-6`, `claude-opus-4-5-20251101`, `claude-sonnet-5-6`, `claude-sonnet-5-5`, `claude-sonnet-5`, `claude-sonnet-4-6`, `claude-haiku-5-5`, `claude-haiku-4-5-20251001`, `claude-fable-5-2`, `claude-fable-5-1`, `claude-fable-5`, `claude-mythos-5-2`, `claude-mythos-5-1`, `claude-mythos-5` and `claude-mythos-preview`.

**Platform.** The feature has stable status on the Claude API, Claude Platform on AWS, Amazon Bedrock, Amazon Bedrock (bedrock-runtime), Microsoft Foundry, and Claude Models on Google Cloud in both its Anthropic managed and Google managed forms.

**Schema validation fallback.** The SDK checks the class-derived schema locally, before any request. When the SDK version is out of date, that check might refuse a schema that the API would accept. For such compatibility issues, the service disables it with `JsonSchemaLocalValidation.NO`:

```java
import com.anthropic.core.JsonSchemaLocalValidation;
// ...

static class BookList {
    public List<String> books;
}

void main() {
    StructuredMessageCreateParams<BookList> createParams = MessageCreateParams.builder()
        .model(Model.CLAUDE_OPUS_5_6)
        .maxTokens(2048)
        .outputConfig(BookList.class, JsonSchemaLocalValidation.NO)
        .addUserMessage("List some famous late twentieth century novels.")
        .build();
}
```

**Streaming.** Structured outputs can be streamed, provided that deserialization waits for the whole response. The service collects the JSON strings from stream events with `MessageAccumulator`, then calls `MessageAccumulator.message(Class<T>)`. That method converts the gathered `Message` to a `StructuredMessage`, which deserializes the JSON into `BookList` automatically.